**Graph Maker from Pagespool only does line graphs, right?**

No, line graphs are one of three kinds that Pagespool lists for the Graph Maker plugin in the Claude marketplace. The first is lines over time, which can carry a goal, a normal range and notes. The second is bars that compare amounts. The third is stacked bars, which show what a total is made of. So a run of savings figures heading toward a goal suits the lines, amounts set side by side suit the bars, and a total broken into its parts suits the stacked bars.